`jobChangeDate` and `previousCompany` are the Common Room Contact properties that show a job change, and `currentCompany` carries the new company's `domain`. The Common Room plugin's contact-research skill reads them for contacts already in the workspace. If the contact was a champion, Claude checks the new company: with `commonroom_list_objects` in Common Room for its owner, customer status and any open opportunity, or otherwise in Prospector, the data used for records outside the workspace. Claude then rates that company's fit against the company context, meaning what the user's company sells and to whom.